**How is hooks.json laid out in the advanced plugin example from Anthropic's plugin-dev plugin?**

The plugin-structure skill in the plugin-dev plugin, part of Anthropic's claude-plugins-official repository, includes a made-up Claude Code plugin called `enterprise-devops` as its advanced example. Its `hooks/hooks.json` is an object whose top-level keys are hook event names: `PreToolUse`, `PostToolUse`, `Stop` and `SessionStart`. Each event holds an array of entries, and every entry has a `matcher` string and a `hooks` array listing the hooks themselves. The `PostToolUse` part of the file shows the nesting:

```json
"PostToolUse": [
  {
    "matcher": "Bash",
    "hooks": [
      {
        "type": "command",
        "command": "bash ${CLAUDE_PLUGIN_ROOT}/hooks/scripts/workflow/update-status.sh",
        "timeout": 15
      }
    ]
  }
]
```